**What a long break means for an MCP Member or Maintainer**

Six months without contributing can cost a Maintainer of the Model Context Protocol (MCP) project their merge rights, once the Core Maintainers have reviewed the case. Coming back means doing the security and governance onboarding again. For a Member the threshold is shorter, at 3 months without contributions, and the way back is a simplified re-familiarization. In both cases the project may, at its discretion, move the inactive person to emeritus status.